Claude, in the multi-tool Python example of Claude Academy's "Claude with Amazon Bedrock" course, automatically breaks a request into logical steps and explains its plan before executing each tool call. The example offers it `get_current_datetime`, `add_duration_to_datetime` and `set_reminder`. One request for a doctor's appointment reminder 100 days out runs a workflow of multiple tool calls, and the output shows the calculated future date along with confirmation that the reminder was set.